The builder of a market-research assistant has old search results removed automatically as sessions grow. She is about to write her own timer that injects "write down your findings now" messages, fearing Claude won't take notes before the results vanish.

Claude Platform already supplies prompts of this kind when two features share a request: the memory tool (files Claude writes and rereads) and context editing (the beta feature, header `context-management-2025-06-27`, that clears old content such as tool results). First, the memory tool instructs Claude to save its progress along the way. Second, when the context approaches the clearing threshold, the API warns Claude to store important information before the clearing happens.

That second prompt has an exception. The API sends no such warning on Claude Opus 5.6 or Claude Sonnet 5.6, so on those two models she should test whether notes get saved in time.